The anthropics/skills repository, Anthropic's GitHub collection of skills for Claude, can be registered as a Claude Code Plugin marketplace. Registration takes one command, run inside Claude Code:

```
/plugin marketplace add anthropics/skills
```

After this step, a user can go on to install a specific set of skills, either `document-skills` or `example-skills`, from the marketplace.